Overnight batch jobs at a retail-catalog company already use most of the request capacity available for Claude Fable 5.1 and Claude Fable 5. An engineer wants to launch a daytime product-comparison feature and worries that late-running jobs will crowd it out.

Rate limits are grouped by model, and the grouping helps here. Claude Fable 5.1 and Claude Fable 5 share one combined limit, while Claude Fable 5.2 has its own, separate rate limit. If the new feature calls `claude-fable-5-2`, its traffic doesn't count against the limit that the overnight jobs draw on.

The Mythos models are grouped differently. Claude Mythos 5.2 shares a single combined limit with Claude Mythos 5.1 and Claude Mythos 5, so requests to `claude-mythos-5-2` count against the same limit as requests to those two earlier versions.